A valuation specialist opens a model that a colleague has passed along and looks for the last forecast year's key figures. He would rather not hunt for them across several sheets.

In models built to the initiating-coverage skill, from the equity-research plugin in Anthropic's anthropics/financial-services repository, they sit at the bottom of the DCF (discounted cash flow) Inputs tab. Step 7 of Task 2 lists four terminal year metrics for the final projection year, which is 2029E in the template:

```
Terminal Year Metrics:
  2029E Revenue         $X,XXX
  2029E EBITDA          $XXX
  2029E EBIT            $XXX
  2029E Unlevered FCF   $XXX
```

The four are revenue, EBITDA (earnings before interest, taxes, depreciation and amortization), EBIT (earnings before interest and taxes) and unlevered free cash flow. Like the rest of the tab, they prepare inputs for the Task 3 valuation.